**The solar panel example of a clear prompt**

The solar panel example in the Claude Academy course "Claude with Amazon Bedrock" shows how to make a prompt to Claude clear. The vague version reads: "I need to know about those things people put on their roofs that use sun - those solar panel things, I think they're called." The clear version replaces it with: "Write three paragraphs about how solar panels work." The rewrite leads with the task and states exactly what is wanted in simple language.